**`claude_project_id` grouping is narrower for a parent organization**

`claude_project_id` grouping, sent with a parent organization's key that reports across child organizations, is held to the first row of the project grouping limits in Claude Platform's Usage and Cost Analytics API (beta, header `analytics-usage-cost-2026-08-24`). The range can be at most 31 days, `time_bucket_width` is `1d` or not set, and `group_by[]` holds no other dimension such as `model`. For these limits, `cost_type` and `token_type` don't count as another dimension. Breaking a limit returns a `400` error.